**Question: Am I right that the runtime URL for the copilot-kit-ag-ui web app gets fixed when I build it? How would I prove that?**

You're right. In the copilot-kit-ag-ui demo from Anthropic's claude-quickstarts repository, the value of `VITE_COPILOT_RUNTIME_URL` is baked into the web app at build time. The demo's Claude Code skill `verify` confirms it in two steps. First, build with the variable set, putting your URL where the dots are:

```sh
VITE_COPILOT_RUNTIME_URL=... npm run build
```

Then grep the `web/dist/assets` directory for that same URL. Finding it in the built files is the confirmation that the build wrote the value into the app.